No computed pattern check is possible on a characteristic that nobody measured. A skill analysing a nonconformance therefore has to know up front that a finding is subjective, instead of finding out partway through its work. In Anthropic's Claude for Manufacturing plugin, the warning travels as `is_subjective: true`, which the ncr-writeup skill sets on such findings, and the skill that needs it before attempting anything is `root-cause-capa`.